Outtake is an AI cybersecurity platform founded in 2023. Its founder and CEO is Alex Dhillon, who was formerly on Palantir's moonshot team. According to Anthropic's profile of the company from July 22, 2026, Outtake uses fleets of AI agents to autonomously detect, investigate, and dismantle threats aimed at its customers. Those customers include leading AI labs, major hedge funds, and US federal agencies.